**Questions and answers after upgrading to Claude Code Action v1.0**

**Why would `track_progress: true` raise an error?**
`track_progress` is the v1.0 input that brings back tracking comments, and using it with an unsupported GitHub event causes an error. For pull requests it accepts `opened`, `synchronize`, `ready_for_review` and `reopened`. For issues it accepts `opened`, `edited`, `labeled` and `assigned`.

**Does any label work on a `labeled` issue event?**
Not by default. On `labeled` and `assigned` issue events that combine `track_progress` with a `prompt`, the label has to match `label_trigger`, which defaults to `claude`, and the assignee has to match `assignee_trigger` when one is set. Setting `label_trigger` to a different label selects that label. A workflow that filters labels in its own `if:` sets `label_trigger: ""`, which accepts any label provided a `prompt` is set.

**How does Claude know which pull request to review?**
The migration guide says always to put the repository and PR context in the `prompt` for PR reviews. These lines come before the task text:

```yaml
prompt: |
  REPO: ${{ github.repository }}
  PR NUMBER: ${{ github.event.pull_request.number }}

  Review this PR for security issues
```

**Where did `timeout_minutes` go?**
It is deprecated. The limit is now set on the job with GitHub Actions' own `timeout-minutes`, not as an input of the action:

```yaml
jobs:
  claude-task:
    runs-on: ubuntu-latest
    timeout-minutes: 30 # Moved to job level
```

**What holds environment variables now?**
The `settings` input does, in place of the deprecated `claude_env`. Its value is JSON, and the variables sit inside an object named `env`.